Sonnet 5 became the alias target for Anthropic API users of Claude Code with v2.1.197, and Sonnet 5.5 replaced it with v2.1.284. Someone on the Anthropic API running a version from v2.1.197 up to just before v2.1.284 therefore got Sonnet 5 when choosing Sonnet by alias. The alias that these two releases updated was `sonnet`.